**Question:** All I need from the Compliance API is the Activity Feed. What's the right key, and does the order of setup steps matter?

**Answer:** A Console Admin API key covers that, and an organization admin creates it in Claude Console. Order does matter. The key carries the `read:compliance_activities` scope only if the admin creates it while the Compliance API is enabled for the organization. Enable the Compliance API first, and create the key second. A key made while the Compliance API was off lacks that scope, so the admin should create a new one after enabling it. If you later need chats or files, this key won't be enough, because those endpoints require a Compliance Access Key created in claude.ai.